Every Friday, an engineer at a wedding-invitation shop adds up log lines by hand to estimate what the verse generator and the RSVP summarizer each cost on the Claude API. The totals never match the bill, and calls from an old prototype are missing entirely.

If each tool runs in its own workspace, a division of API usage inside a Claude Platform organization, the Usage and Cost Analytics API can track usage and costs for each one. The prototype's calls went through the default workspace that every organization has. The Usage and Cost Analytics API reports that workspace's usage and costs under its own `wrkspc_` ID, the same ID that responses carry in the `anthropic-workspace-id` header. The legacy Usage and Cost API differs on this point: its reports show `null` for the default workspace's `workspace_id`.